Sonnet solo, Sonnet executor with Opus advisor, and Opus solo are the three setups that Anthropic recommends testing with an existing eval suite. Building the middle one, where Sonnet runs the task and Opus gives guidance, means adding the `advisor_20260301` tool to a Messages API request, adjusting the system prompt to suit the use case, and sending this beta header:

```
anthropic-beta: advisor-tool-2026-03-01
```

Those are the setup steps that Anthropic gave on April 9, 2026 for the advisor tool, available in beta on the Claude Platform.